Halfway through a first test run, a graduate student sees several of the agent's commands come back with errors and is tempted to relax the sandbox rules until everything passes.

The `openshell-sandbox` skill, which sets up NVIDIA OpenShell as the sandbox for Claude Managed Agents, tells Claude not to loosen the policy to make an error go away. In the first session, the agent is given five test commands, and three of the five are supposed to fail. Those failures are expected results of the policy in `policy.yaml`.

Two settings in particular should stay as they are:

```yaml
enforcement: enforce
compatibility: hard_requirement
```

The skill says to keep both because the defaults for these settings let violations through. If the student removed either line or fell back to its default, the sandbox would allow things the policy is meant to block.